Reliable knowledge cutoff is the date through which a Claude model's knowledge is most extensive and reliable. The four current models split into two pairs on this measure. Claude Fable 5.2 and Claude Haiku 5.5 have a cutoff of June 2026. Claude Opus 5.6 and Claude Sonnet 5.6 have a cutoff four months later, in October 2026.